A freight brokerage assistant books a truck through a carrier system that needs several minutes to confirm, and each booking is billed. Reviewing logs, the developer finds one conversation in which the confirmation was delivered, yet Claude requested the same booking a second time.

The booking tool uses async tools on the Claude API: the call is answered at once with a running result, and the confirmation follows as a late result. On models that support async tools, Claude in rare cases calls the same tool again and doesn't use the late result. Wherever a second run would cost money or change something, the application should make a repeat call safe.

For the brokerage, that means checking whether this shipment already has a job before contacting the carrier. If the job is still running, return that job. If it has finished, return its stored result. The work is not started again.